Kwame asked Claude Code to adjust the checkout logic in an online store. The reply sounded certain and the summary was tidy, so he is tempted to commit and go to lunch.

He should read the changes first. Claude can be confidently wrong, so an assured tone does not prove that the code is correct. Two habits are recommended for Claude Code users: review diffs, the line-by-line changes, before committing, and verify any change that touches a critical path. Checkout is such a path for Kwame's store.

A useful attitude is to treat Claude Code like a sharp junior developer, not an oracle. Kwame reads the diff as he would a capable new colleague's work, confirms that checkout still behaves correctly, and commits after that.